Every judge sub-agent and every worker sub-agent in a multi-round proof attempt receives the problem statement pasted into its brief or prompt, so the orchestrating session has to read that statement completely first. The stored copy is unaltered: a problem file is duplicated byte for byte with `cp`, and a problem typed as text is saved without additions, cuts or rewording. It lives at DIR/problem.md, inside a run directory DIR that is created along with DIR/judge/ by `mkdir -p`. These are the new-run setup rules of `/math-proof:siege`, a skill in Claude Code's math-proof plugin.